**The Agent SDK `settings` option and cross-session messages**

The Agent SDK's `settings` option is where an app on macOS or Linux sets `crossSessionInbound` to `accept` so that it receives messages from Claude Code sessions whose config directory differs from its own. This matters because Claude Code v2.1.349 and later can refuse such messages when the app sets `CLAUDE_CONFIG_DIR` and also excludes the `user` setting source. Choose `accept` only when you trust the sessions that are able to message the app. The setting itself looks like this:

```json
{
  "crossSessionInbound": "accept"
}
```